Searching a custom OpenTelemetry collector's spans for the specific name of an MCP connector tool used in Claude for Excel, PowerPoint, Word, or Outlook will not match the recorded tool name. The Claude for M365 add-in normalizes tool names on spans before sending them. Every MCP connector tool appears under the literal `mcp_tool`, and any remaining name outside the add-in's own set of tools appears as `unknown_tool`.